**I assumed the `error` field in Claude Code's `api_retry` event is a free-form message that I'd have to match with a regex. Is it?**

No, it is a category string. In the `system/api_retry` event, which Claude Code emits in `claude -p` `stream-json` output before retrying a failed API request, `error` takes one of twelve values:

- `authentication_failed`
- `oauth_org_not_allowed`
- `account_on_hold`
- `billing_error`
- `rate_limit`
- `overloaded`
- `invalid_request`
- `model_not_found`
- `server_error`
- `max_output_tokens`
- `cloud_credential_error`
- `unknown`

Compare the string directly, for example to word your retry notice differently for `rate_limit` than for `overloaded`. The HTTP status code is separate and appears in `error_status`, which is `null` when the attempt got no HTTP response from the API.